**Publishing the DNS record that proves domain ownership to Claude**

To show that your company owns its domain for Claude single sign-on (SSO), you add one more TXT record at your DNS provider and leave the existing TXT records in place. Use precisely the domain you typed during verification, subdomains included. The box on the setup screen shows only part of the value, so take it with the copy button, and do not alter upper or lower case when pasting. A correctly copied value starts with `anthropic-domain-verification-`.